The contextual layer is one of the three data access layers of a Zoom App, a web app loaded in the Zoom client's embedded browser. It relies on APIs of the Zoom Apps SDK (`@zoom/appssdk`), such as `getMeetingContext`, and returns meeting, user and participant information. According to the architecture guide in the Zoom plugin's zoom-apps-sdk skill, the only auth it requires is a call to `config()`.

```javascript
import zoomSdk from '@zoom/appssdk'
zoomSdk.config({...})
zoomSdk.getMeetingContext()
```